Time to first token (TTFT) measures how long a language model such as Claude takes to generate the first token, or unit of output text, after it receives a prompt. Several factors can influence the value. They include the size of the model, the capabilities of the hardware, network conditions, and the complexity of the prompt.